**Q: What happens to a background shell command when Claude Code restarts or updates the session's process? And can I opt out?**

Starting with Claude Code v2.1.196, background shell commands survived the session's process being stopped, restarted, or updated. That applied on Windows as well. The change was part of agent view, the research-preview feature opened with `claude agents` for managing background sessions.

To turn this handoff off, set the environment variable `CLAUDE_CODE_DISABLE_BG_EXIT_HANDOFF` to `1`:

```bash
CLAUDE_CODE_DISABLE_BG_EXIT_HANDOFF=1
```

In v2.1.198, the exit handoff was extended to cover background subagents too.